Claude Models on Google Cloud (Anthropic managed) leaves no optional category among Sealed Safety Data, Transcripts, and Safety Cases when Enterprise Frontier Safeguards (EFS, in beta) is used. Each of them requires customer-owned storage, a bucket in your own cloud account. Sealed Safety Data is encrypted prompts, responses, and model reasoning, and a Transcript is a readable prompt-and-response copy. Claude Platform is looser: there, only Sealed Safety Data must use your bucket.